A developer at a robotics startup types `/feedback` to report an odd result and finds it turned off. He also notices that his installation has stopped updating itself. Both symptoms trace back to one switch that his administrator set in the Enterprise Admin Console, on the **Telemetry & updates** page under **Organization settings > Desktop 3P**. For Claude Code in the terminal, **Block nonessential telemetry** turns off automatic updates and `/feedback`. The similarly named switch on that page does something else: **Block essential telemetry** makes Claude Code send no error reports. An administrator who wants developers to keep automatic updates and `/feedback` leaves **Block nonessential telemetry** off. One who wants to stop error reports uses **Block essential telemetry**.